A catering company's ordering agent returned two supplier orders that looked complete, but the response ended with an unfamiliar stop reason. The developer is tempted to place the orders that seem valid and ignore the rest.

That stop reason was `schema_enforcement_failed`, which belongs to strict tool use on the Claude API: `strict: true` on a tool definition makes Claude's inputs follow its JSON Schema. Sometimes a strict call doesn't match the schema, or names a client tool missing from the request. On models later than Claude 5.5, such as `claude-opus-5-6`, the response can then hold fewer calls with no error, and in rare cases it stops with `schema_enforcement_failed`. Throw that whole response away. No call inside it should run, however tidy it looks, because type-safe parameters are guaranteed when the stop reason is `tool_use`.